**Why a Claude Code mod's notification wasn't sent**

Sessions without a terminal, including a `-p` run, the Agent SDK, the desktop app, the VS Code extension and cloud sessions, answer `no-surface`. So do calls made while the mod loads before the session starts, or while Claude Code exits. A user who set `preferredNotifChannel` to `notifications_disabled` produces `disabled`. The `auto` setting on a terminal Claude Code can't notify yields `no-channel`. If a different mod's `ui.notify` hook replied on Claude Code's behalf without sending, the value is `refused`. Each appears as `reason` in the `{ isSent: false, reason }` result of `$.ui.notify`.